Claude Code in the terminal and claude.ai are the two surfaces that Anthropic names for encrypting certain new Claude data at rest under a key the organization holds in its own cloud account. On both, the capability has reached general availability for eligible Claude Enterprise organizations. The feature offered on these surfaces is customer-managed encryption keys, or CMEK, which replaces an Anthropic-managed key with the organization's own.